# Troubleshooting: the Anthropic TypeScript SDK throws AnthropicError before sending a Messages request

**Symptom.** A call to `client.messages.create()` in the Anthropic TypeScript SDK throws an `AnthropicError`, and no request reaches the Claude API. A handler that checks only for `APIError` doesn't match it, because `AnthropicError` is the parent class of `APIError`.

```typescript
await client.messages.create({
  max_tokens: 25000,
  messages: [{ role: "user", content: "Hello, Claude" }],
  model: "claude-opus-5-6"
});
```

**Cause.** For a non-streaming Messages request, the SDK derives a duration estimate from `max_tokens`. Above 21,333 tokens the estimate passes 10 minutes, so the SDK refuses to send. The risk behind the check is practical: on some networks an idle connection might be dropped after a while, leaving the caller with a failure or a timeout and no answer from Anthropic.

**Preferred fix.** Stream the response. Calling `client.messages.stream()` followed by `finalMessage()` still yields one complete message, and `stream: true` is the choice for code that reads events directly.

**Second fix.** Reduce `max_tokens` to 21,333 or below when the task doesn't need more output.

**Last resort.** Set `timeout`, in milliseconds, on the client or as a per-request option such as `{ timeout: 120 * 1000 }`. Any value disables the long-request check. Use it only when you can neither stream nor lower `max_tokens`.

**After switching to `client.messages.stream()`.** Code that chained `.asResponse()` onto the old call to read raw response headers has to change. That method belongs to `APIPromise`, the promise type that most SDK methods return, and the streaming helper doesn't return one. Call `.withResponse()` on the stream to get the headers. The `client.beta.messages.toolRunner()` helper also lacks an `APIPromise`, and its headers are reached through SDK middleware.